**We're about to ship a browsing feature to customers using Claude's browser use tool. Whose network do the visits come from, and is there anything we owe users first?**

The visits come from yours. `browser_toolset_20260801` is a client toolset: your application runs the browser, and nothing executes on Anthropic's side. Each site Claude opens therefore sees the network identity of your executor, the code that performs the calls in your environment. In the other direction, the Claude API learns about a page only through the tool results you send back, so what you put in those results determines what page content reaches it.

Before you enable browser use in the product, tell your end users about the relevant risks and get their consent.